**Q: I've got a coordinator with subagents on Claude Managed Agents, and I'd love to watch what each one is writing as it happens. Is there a notebook that shows how?**

There is: `CMA_watch_subagents_live.ipynb` in the anthropics/claude-cookbooks repository. It builds a curriculum-planning team that you can watch in real time, and it builds on the shapes introduced in `CMA_coordinate_specialist_team.ipynb`.

The feature you want is per-thread `event_deltas`, which make subagent text stream live. The notebook covers three further topics: `initial_events` on session create, per-agent model `effort` used as a cost lever, and versionless `agents.update`.